A dashboard at a wedding-photography platform groups the album-layout agent's model calls by session, using a header that the team's proxy logs. Some rows arrive with no session value, and a second deployment on Amazon Bedrock produces none at all.

Both gaps match how self-hosted Claude Managed Agents sends its ID headers: `anthropic-managed-agents-session-id`, `anthropic-managed-agents-agent-id`, and `anthropic-managed-agents-environment-id`. They accompany model calls only when the Claude API is the inference provider, the service that answers those calls. The proxy sees them because `ANTHROPIC_BASE_URL` names it; when that variable points to a proxy or gateway, the headers go there.

Under any other inference provider, the server never sends them, which explains the Bedrock deployment. The server's checks that its model-call credential is valid carry none of the three headers either, so the dashboard should expect those requests to have no session, agent, or environment value.